# Worked example: a Dracula theme file for Claude Code

Suppose you like Claude Code's dark preset but want a different prompt accent, error color and success color. A custom theme handles this, and each one is a single JSON file stored in `~/.claude/themes/`.

Save the following as `~/.claude/themes/dracula.json`:

```json
{
  "name": "Dracula",
  "base": "dark",
  "overrides": {
    "claude": "#bd93f9",
    "error": "#ff5555",
    "success": "#50fa7b"
  }
}
```

The file uses all three available fields, although every one of them is optional.

- `name` is a string that `/theme` displays as the label, here "Dracula". Had you omitted it, the label would be the filename slug.
- `base` is a string naming the built-in preset that the theme builds on.
- `overrides` is an object whose keys are color tokens, the named colors of the interface, and whose values are colors. Only `claude`, `error` and `success` change here. Every token that the object leaves out falls through to the dark preset.

The slug is the filename minus `.json`, so this theme's slug is `dracula`. When you select it in `/theme`, Claude Code records `custom:dracula` as your theme preference, following the pattern `custom:<slug>`.

You can keep tuning the colors while a session runs. Claude Code watches the themes folder and reloads whenever a file is added or changed, so a save in your editor takes effect without a restart. One exception applies: if this is your first theme file and it does not show up in `/theme`, restart Claude Code once.